**The `strict` field of a plugin entry**

`strict` is a boolean on a plugin entry in a Claude Code `marketplace.json`, with a default of `true`. It decides the outcome in one situation: the fetched plugin has its own `plugin.json`, and the entry also declares at least one component field. The six component fields are `commands`, `agents`, `skills`, `hooks`, `outputStyles`, and `themes`. Depending on `strict`, those entry fields are either combined with `plugin.json` or rejected as a conflict.